Owen's agency is shutting down its self-hosted token server and moving to a big hosted platform that many unrelated companies share. He tries to point the existing trusted-provider entry in his Anthropic organization at the platform's address, and the request is rejected.

He is calling the Claude API's beta Update Federation Issuer endpoint, `POST /v1/organizations/federation_issuers/{federation_issuer_id}`, with a new `issuer_url`, the value that a token's `iss` claim must match. The endpoint rejects a change of `issuer_url` to a well-known shared platform while any live rule under that issuer would not constrain tenant identity, meaning which customer of the platform a token comes from. One such rule is enough to block the change.

Owen reviews the live federation rules under the issuer until none would leave tenant identity unconstrained, then resends the update with his `org:admin` OAuth access token. Admin API keys are not accepted by this endpoint.